# Troubleshooting: a Claude Code plugin component errors on `${user_config.*}`

**Symptom.** You wrote a reference such as `${user_config.api_token}` into a hook, a monitor or an MCP server's `headersHelper`, and the component reports an error and never runs. `${user_config.KEY}` is the syntax for inserting a value that the user entered for one of the plugin's `userConfig` fields.

**Cause.** Three fields refuse this syntax: shell-form hook commands, monitor commands, and the MCP `headersHelper`. Claude Code hands each of them to a shell, and the shell would parse the inserted value a second time. The component fails instead of running.

**Fix for a shell-form hook.** There are two routes. Convert the hook to exec form and put the reference in `args`, where substitution is supported. Or leave the hook as it is and read the value from its environment as `CLAUDE_PLUGIN_OPTION_<KEY>`, with the key in uppercase, for example `$CLAUDE_PLUGIN_OPTION_API_TOKEN`.

**Fix for a monitor.** A monitor is a shell command that Claude Code keeps running in the background. The environment route doesn't work here, because monitor processes aren't given `CLAUDE_PLUGIN_OPTION_<KEY>`. Claude Code offers no way to deliver the value, so remove the reference and write the script to obtain the value by its own means.

**Fix for `headersHelper`.** Claude Code can't supply the value here either. The helper's environment includes these variables:

- `CLAUDE_PLUGIN_ROOT`
- `CLAUDE_CODE_MCP_SERVER_NAME`
- `CLAUDE_CODE_MCP_SERVER_URL`

Option values aren't among them, so the helper script must obtain what it needs itself.